A maintenance coordinator only has periodic file dumps of repair history, not live tickets, and asks whether stoppage records need a different layout because of it. They do not. When no CMMS (maintenance system) connector is live, the downtime record contract in Anthropic's claude-for-manufacturing plugin does not change. The `maintenance_wo` field, which holds the maintenance ticket, and `cited_work_orders`, which lists the work orders supporting the leading cause, are populated from exported maintenance history instead of live tickets. He should also read one field with care: `pm_adjustment_proposed`, which records whether a PM plan change was drafted, may be false because the current PM interval was not readable. The report's freshness banner must still name the record as export-sourced.